`~/.config/zoomus.conf` is a configuration file that the Zoom plugin's Session Join Pattern guide creates when the Zoom Video SDK runs on headless Linux. The guide, found in Anthropic's knowledge-work-plugins repository, installs `pulseaudio` first and then writes a `[General]` section holding one line, `system.audio.type=default`:

```bash
sudo apt install -y pulseaudio
mkdir -p ~/.config
echo "[General]" > ~/.config/zoomus.conf
echo "system.audio.type=default" >> ~/.config/zoomus.conf
```